**The `traces/` directories**

The `traces/` directories hold the conversation transcripts in the `/claude-api hillclimb` workflow for improving a Claude-powered app against a fixed eval. They are what the analyzer, which studies results and proposes the next change, reads between rounds. Each round keeps its own directory with one file per rep (repetition of a case). That arrangement lets the analyzer diff `baseline/traces/case_17_rep0.json` against `v2/traces/case_17_rep0.json`, for example, and see exactly what behavior changed.